`computer_20251124` and the advisor tool accounted for two of the changes that could break Claude Sonnet 5 code when Claude Sonnet 5.5 launched on September 28, 2026. The first, an earlier computer use tool, wasn't accepted by Claude Sonnet 5.5 on the Claude API or on Claude Models on Google Cloud (Google managed). The second, used with Claude Sonnet 5.5, rejected Claude Opus 4.8, Claude Opus 4.7, and Claude Sonnet 5 as advisors.